More than $50 billion in client assets is collectively managed by the Registered Independent Advisors at US wealth management firms served by one AI platform, whose purpose is to automate advisors' administrative work from start to finish. That platform is Nevis (Nevis Wealth). Although its customers are American firms, Anthropic's case study gives its location as Europe, its company size as small, its industry as financial services and its Anthropic product as the Claude Platform.